**I remember the Claude apps gateway always setting all three OTEL exporters to `otlp`. Now clients show `OTEL_LOGS_EXPORTER=none`. Did I misconfigure something?**

Probably not, because what you remember is the older behavior. Before Claude Code v2.1.265 on the gateway server, the Claude apps gateway pushed `OTEL_METRICS_EXPORTER`, `OTEL_LOGS_EXPORTER`, and `OTEL_TRACES_EXPORTER` all as `otlp`, including for signals that no destination had opted into.

From v2.1.265, each variable follows your `telemetry.forward_to` list in `gateway.yaml`. It's `otlp` when at least one destination enables that signal and `none` otherwise. Destinations default to metrics only, so a setup with no explicit switches gives `otlp` for metrics and `none` for logs and traces. Setting `logs: true` on one destination changes `OTEL_LOGS_EXPORTER` to `otlp`.